**Cockcroft-Gault, CBC and local reference ranges in a drafted protocol**

Creatinine clearance computed with the Cockcroft-Gault equation sits alongside a comprehensive metabolic panel in the lab plan that Claude is told to write for a trial's safety assessments. Blood counts come from a CBC with differential on an automated hematology analyzer, and participants need not fast for it. Results are judged against local lab normal ranges. PT/INR, aPTT and urinalysis appear only where they are relevant. This specification belongs to Section 8.2 of protocols produced by the clinical-trial-protocol skill, part of the healthcare plugin in Anthropic's anthropics/healthcare repository.